Up to three AI systems can be recorded while first setting up Anthropic's AI governance plugin, and the rest can wait:

```
/ai-governance-legal:ai-inventory add
```

That command adds systems afterward. During setup, each system goes through the ai-inventory skill's Add flow and classification walk-through, with entries saved to `~/.claude/plugins/config/claude-for-legal/ai-governance-legal/ai-systems.yaml`. The step is optional. A user outside the EU, or one who says no, gets a note in the config and the interview proceeds. The offer of 1-3 systems comes from the cold-start-interview skill of ai-governance-legal.